**Decision guide: where to write a message in a Claude Code project**

Projects in Claude Code, a public beta on Pro, Max, Ultra, Team, and Enterprise plans, give you more than one place to tell Claude something. The project conversation is where Claude coordinates the work. Each thread, the session that carries out one task, has a message box of its own. Project memory holds what Claude should remember.

**You want to redirect one specific thread.** Write in that thread's message box. Click the thread in the conversation, or its row in the **Threads** tab, and it opens in the Overview pane beside the conversation. A message typed there goes straight to the thread. A follow-up in the project conversation reaches it only when Claude matches the follow-up to that thread.

**A thread is waiting on a permission prompt, or must halt.** Open the thread in the same way. There you can answer the prompt, read Claude's messages to see what it is working on now, or interrupt it with **Stop**, which replaces the send button while the thread is working.

**You want to change how Claude coordinates.** Say so in the project conversation. That covers how many threads run at once, when updates are posted, and when pull requests open. "Reuse an existing thread for follow-ups in the same area" and "Only post when something finishes or is blocked" are typical requests. Claude keeps to these as instructions, and they are not enforced settings.

**Claude needs to remember something later.** Put it in project memory. The conversation works from recent messages, recent threads, and project memory, not from its full history.